Halfway through a large refactor of her billing service, Marisol notices that Claude Code sometimes pauses to get a second opinion from another model. She cannot see a pattern and wants to know which rule triggers the pause.

No fixed rule triggers it. She is seeing the advisor tool, a deprecated Claude Code feature that lets the main model consult a second, typically stronger model. Her session pairs Sonnet 4.6 as the main model with an Opus advisor, started with:

```bash
claude --advisor opus
```

The main model decides when to make each call, so the timing is model-driven rather than rule-based. Sonnet 4.6, like the other supported main models, tends to consult at three moments: before committing to an approach, when an error keeps recurring, and before declaring a task done. For Claude subscriptions and Anthropic Console accounts, the advisor turns off on January 5, 2027 UTC (January 20 for Enterprise organizations billed through AWS Marketplace).